`<chart-digest>` is the value that ties a Claude Enterprise MCP tunnel deployment to the chart you verified. Without it, you get whichever chart the registry serves. Helm behaves that way when the digest is empty, so any script that fills it in must stop on an empty value. Argo CD 3.1 or later behaves that way when `targetRevision` contains a version, so keep the digest in that field:

```yaml
source:
  repoURL: oci://us-docker.pkg.dev/anthropic-public-registry/charts/tunnel
  path: .
  targetRevision: <chart-digest>
```